Being an Owner in one Claude organization gives no setup rights in another, because roles don't carry over between organizations. That matters for Claude Tag (Claude working in Slack channels, on Team and Enterprise plans), where pairing a Slack workspace and switching the product on are both limited to Owners of the organization concerned. There are two ways forward for a non-Owner: hand setup to an existing Owner, or get promoted by one on the members page, `claude.ai/admin-settings/members`.